`fine-grained-tool-streaming-2025-05-14` is a beta header that must be removed from Claude Sonnet 5.6 requests that use the `computer_toolset_20260801` computer use toolset, because the combination returns a 400 error. In its place, set `eager_input_streaming: true` on each user-defined tool that needs it. In this Python example, `streaming_tools` is a list of your own tool definitions:

```python
streaming_tools = [
    {**tool, "eager_input_streaming": True} for tool in streaming_tools
]
```